"Manage apps & device" is the Google Play Store option to choose after tapping the profile icon when manually updating Claude for Android. It is the third of five steps, following the opening of the Play Store app and the tap on the profile icon at the top right. Selecting it leads on to Updates available, under which the user taps "See details."